Each month, a controller at a retail chain downloads spreadsheets by hand, divides the AI bill among departments and checks that the invoice matches what was used. She would prefer that the numbers flow into her own systems.

According to Anthropic's announcement of May 7, 2026, the Claude Enterprise Analytics API now returns token usage and USD cost so that organizations can track spend beyond dashboards, CSV exports and the monthly bill. Anthropic names three destinations for the data: chargeback, which is billing costs back to internal teams; an organization's own BI (business intelligence) tools; and invoice reconciliation.

For chargeback, the controller can use `user_cost_report`, which breaks cost down by user. For reconciliation, `cost_report` gives totals over time. The endpoints are in beta for organizations on consumption plans, and on seat-based plans cost data only covers extra usage.